**Which key reaches Microsoft 365 write tools in a local Code session**

In a local Code session of Claude Desktop on 3P, the built-in Microsoft 365 connector's write tools fall under a key that leaves most other tools untouched. That key is `mcpWriteToolsAlwaysAllowEnabled`, and it covers those write tools on Claude Desktop 20.12914.0 or later. An administrator should not expect it to govern most other MCP tools in local sessions, since they are outside its scope.